A freelance web developer has just rewritten three files in a client's repository and wants them checked on her own laptop before she hands the work over. She has never installed the checking tool and would like results that a script can read.

The `codacy-analysis-cli` skill, part of the Codacy plugin for Claude Code, fits this case. It uses the Codacy Analysis CLI, a command-line tool, to run local static analysis, which means examining code without running it. The analysis can cover a whole repository or specific files, so she can limit it to her three. The skill also handles the surrounding work: installation, initialization, dependency management, dry-runs, and analysis with JSON output. Installation covers her missing tool, and JSON gives her script a structured format. With the plugin added, she asks Claude Code to run the local Codacy analysis on those files.